# Questions and answers: scheduled `claude -p` runs and a plugin's missing MCP tools

A job runs Claude Code with `claude -p` several times an hour and relies on a stdio MCP server that a plugin provides. At 09:00 the connection to that server fails.

**What does the 09:10 run do?**
It doesn't start the server, because the failure is under 15 minutes old. Claude Code shows `Skipping connection (recent failure cached; retries automatically in 15 min, or edit the plugin config to retry now)`, and the run continues without the server's tools.

**Why doesn't the 09:10 run show the real error?**
The skip message replaces the error from the failed connection. The next actual attempt, if it also fails, is reported with its own error.

**If the 09:10 run is still going at 09:16, does it pick up the server?**
No. Claude Code doesn't try the server again within a session when the 15 minutes end.

**Which run retries?**
Any new session or `claude -p` run started at least 15 minutes after the most recent failed connection. With 09:00 as the last failure, a run started at 09:15 or later tries the server. A fresh failure at that point becomes the most recent one, and the 15 minutes count from it.

**The server was fixed at 09:05. Can the wait be skipped?**
Yes. Open an interactive Claude Code session that loads the same plugin, on the job's machine, under its operating system account, and with its `CLAUDE_CONFIG_DIR` value. Reconnect the server from `/mcp`. Once it connects, the next `claude -p` run tries the connection.